Priya maintains a small server that exposes inventory tools to AI clients, and she copied a schema from a colleague that says nothing about which version of JSON Schema it follows. She wonders whether clients will guess differently and validate her inputs inconsistently.

The Model Context Protocol (MCP) specification 2026-07-28 settles the question. A schema's version, called its dialect, can be declared in a `$schema` field. When that field is absent, the schema is JSON Schema 2020-12, and both MCP clients and servers must support 2020-12 for such schemas. Priya can leave this schema as it is:

```json
{
  "type": "object",
  "properties": {
    "name": { "type": "string" },
    "age": { "type": "integer", "minimum": 0 }
  },
  "required": ["name"]
}
```

Clients and servers should also document which dialects they support, so Priya adds a list of her server's supported dialects to its documentation.